A consultant preparing a market-sizing slide has estimates from several research firms plus a combined figure at the bottom. In her draft every row looks alike, and readers miss both the column titles and the combined line.

The pitch-deck skill in the Pitch Agent plugin of Anthropic's financial-services repository gives special styling to two rows. The header row uses bold text on a shaded background in the template's brand color, with white or otherwise contrasting text. The consensus or total row, which would hold her combined figure, uses bold text, a separator line above it and distinct background shading.

These rules apply to real PowerPoint table objects, which the skill requires for tabular data. Its `reference/xml-reference.md` file covers the XML implementation.